Adaptive thinking on Claude Sonnet 5.6 changes responses in three ways that raise no API error yet can break code written to run with thinking off:

- A response can begin with `thinking` blocks.
- Thinking counts toward `max_tokens`, which is `maxTokens` in Java and PHP and `MaxTokens` in C# and Go.
- The model's progress updates between tool calls come back empty by default.

Code that reads Claude API responses needs updating to handle all three.